**Q: Are the API credits from my Claude Max plan limited to certain models or to plain Messages calls? I run batch jobs and I'm prototyping an agent.**

They're broader than that. The monthly API credits for Max, Ultra, and Team plans work with any available Claude model on the Claude Platform. Covered usage includes:

- The Claude API, both the Messages API and the Message Batches API
- The Playground in the Claude Console
- Claude Managed Agents
- The Claude Agent SDK

Your batch jobs are covered through the Message Batches API, and your agent is covered whether you build it on Claude Managed Agents or the Claude Agent SDK. Interactive Claude Code is not covered.